A systems administrator at a regional publisher is halfway through a OneLogin form that asks for addresses and identifiers belonging to Claude. She doesn't have them, so she starts drafting a support ticket to request them.

No ticket is needed. For OneLogin single sign-on (SSO) with Claude, the Audience (Entity ID), the ACS URL and the SCIM credentials are all provided in the WorkOS setup flow inside the Claude organization's settings. Contacting Support is not how they are obtained.

She should start the SSO setup flow in those settings first, then keep it open next to the OneLogin Admin portal and copy values across as each step asks for them. This applies to Team plans, Enterprise plans and Console organizations with a parent organization. The SCIM credentials, used for automatic user provisioning, matter only on Enterprise plans and eligible Console organizations.